**An immediate upgrade from a free Claude account**

For someone who has just created a Claude account, or who has been using Claude for free, there is no waiting period after confirming a gift. The account moves to whichever plan was gifted right away, and full access lasts as long as the gift does. This is how redeeming a Claude gift subscription works for new and free users.